**Picking a model for an agent that will start its own sessions**

A Claude Managed Agents scheduled deployment lets an agent begin sessions autonomously on a recurring cron schedule. It is handled through the Deployments API within the Claude API, which also exposes run history. Before scheduling an agent, find its model ID in the supported set, grouped here by family.

- **Opus:** `claude-opus-4-5-20251101`, `claude-opus-4-6`, `claude-opus-4-7`, `claude-opus-4-8`, `claude-opus-5`, `claude-opus-5-5`, `claude-opus-5-6`
- **Sonnet:** `claude-sonnet-4-6`, `claude-sonnet-5`, `claude-sonnet-5-5`, `claude-sonnet-5-6`
- **Haiku:** `claude-haiku-4-5-20251001`, `claude-haiku-5-5`
- **Fable:** `claude-fable-5`, `claude-fable-5-1`, `claude-fable-5-2`
- **Mythos:** `claude-mythos-preview`, `claude-mythos-5`, `claude-mythos-5-1`, `claude-mythos-5-2`

Only two of the twenty IDs carry a date suffix, `claude-opus-4-5-20251101` and `claude-haiku-4-5-20251001`. Six belong to the 4.x generation: four Opus models, one Sonnet and one Haiku. A team whose agent runs on `claude-sonnet-4-6` or `claude-opus-4-7` can therefore schedule it without moving to a newer model.

Two conditions apply whichever model you choose. First, the feature is in beta on the Claude API, on Claude Platform on AWS and on Claude Models on Google Cloud (Anthropic managed), and its beta header is `managed-agents-2026-04-01`. Second, scheduled deployments fall outside zero data retention (ZDR), except for self-hosted Managed Agents under Legacy ZDR. A session is a stateful resource, so the transcript of each scheduled run remains until you delete it.